A consultancy sets up Claude-account logins for several clients, among them a dental-supply wholesaler and a furniture maker, and reuses one publishing runbook for all. One client's launch didn't follow the script, so the consultant wants an intake question list.

Four cases depart from the standard way of publishing a Sign in with Claude (beta) OAuth app:

- **Linked billing:** the app follows the testing and publishing process for Linked billing, and the sign-in rules still apply.
- **Organization-only apps:** no review is needed to go live, and members can sign in while a change is reviewed.
- **Invoiced billing:** when Anthropic invoices the organization, the app is live upon publishing, and changes need no review.
- **EU default workspace:** the Claude Console can't send an app or a change for review, so contact Anthropic support.